**How do I restrict live artifacts in Claude Desktop on 3P? Is it all or nothing?**

There are finer controls. Live artifacts are interactive pages that Claude saves on the device, and an administrator of Claude Desktop on third-party (3P) can set these keys:

- `liveArtifactsEnabled` set to `false` turns off live artifacts.
- `artifactsClaudeEnabled` set to `false` stops live artifacts from asking Claude.
- `artifactsConnectorsEnabled` set to `false` stops live artifacts from calling users' connectors.

The last two require Claude Desktop 19.9903.0 or later. To keep live artifacts but stop both behaviors:

```json
{
  "artifactsClaudeEnabled": false,
  "artifactsConnectorsEnabled": false
}
```

Note one side effect: in version 20.10192.0 or later, `artifactsConnectorsEnabled` set to `false` also stops users from sending designs to other apps.